Behind a company's internal proxy sits a tool that reviews database migration plans with the Claude API. Short plans stream back without trouble. On long ones, the connection drops before any answer text appears, and the logs show a timeout. The developer traces it to a timer that restarts only when visible text arrives, so a long stretch of thinking (the reasoning that Claude does before it answers) runs the clock out. There are two fixes when a stream times out while Claude thinks. One is to reset the timer on every event in the stream, whatever its kind. The other is to raise the timeout. The timer can belong to the client or to the proxy, so the developer finds out which one is closing the connection and changes that one.